An accountant named Olu links a client's income statement, balance sheet and cash flow statement into one forecast. Cash rises when receivables rise, which strikes him as backwards, and he wonders what else he has missed.

His workbook is a 3-statement model, and the audit-xls skill names four bugs specific to that type. The skill is found in the earnings-reviewer plugin of Anthropic's anthropics/financial-services repository. These checks belong to model scope, the whole-workbook audit, and follow identification of the model type.

Olu's symptom fits the first bug, working capital changes with the wrong sign. The second is depreciation that doesn't match the PP&E (property, plant and equipment) schedule. The third is a debt maturity schedule that doesn't match principal payments. The fourth is dividends that exceed net income without explanation. The skill tells Claude to report findings first and to fix them on request.